**Q: I just became the owner of our organization in Claude for Government and people say they can't use Claude yet. Is there one place that tells me what's missing?**

Yes, the Readiness page in the organization admin portal. It shows what your organization still needs before its members can use Claude, and it points to where each item gets resolved. The checks cover things such as credits, spend caps, seats, seat tiers, models, and enabled products.

The page is built for organization owners in two situations: setting up an organization for the first time, and working out why users are unable to use Claude. Your situation matches the second, so start there and see which items are unfinished.